# Decision Guide: How to Use AI for Study and Where to Learn the Framework

Students starting with Claude Academy's AI fluency material face two choices: which mode of AI use to favor, and which course to take.

## Augmentation or automation?

The AI Fluency Framework separates two modes. Automation means having AI do the work for you. Augmentation means working with AI so that it adds to your own work.

When the purpose is learning, choose augmentation. The framework emphasizes it and treats it as more valuable than automation in a learning context. A student who asks an AI to produce a finished essay is automating, while a student who writes the essay and works with an AI to test its argument is augmenting.

## Introduction or full treatment?

| What you need | Where to go |
|---|---|
| An introduction to the framework | The 4D Framework lesson in the AI Fluency for Students course |
| The full breakdown and many practical exercises | The separate course "AI Fluency: Framework and foundations" |

The names "AI Fluency Framework" and "4D Framework" refer to the same thing. The four Ds are Delegation, Description, Discernment and Diligence, competencies that combine to create genuine AI Fluency. The student course introduces them, and anyone who wants complete coverage should continue to "AI Fluency: Framework and foundations".

## Will the framework go out of date?

Changes in AI technology are no reason to skip or postpone it. All four competencies stay relevant however the technology develops.